**If I quit a Claude Code session that was running in a worktree, could it delete my work?**

Claude Code skips asking you only when there is nothing to lose. When you exit an unnamed worktree session, it can remove a worktree that it created with git if two conditions hold: `git status` is clean, and there are no new commits.

If the worktree has changes or new commits, Claude Code asks you first. It also asks first when the session has a name, whether you set it with the `-n` flag or with `/rename`.

Non-interactive `claude -p --worktree` runs are different. They exit without asking, and you remove their worktrees yourself.